# Handover letter: why our MCP conversations keep the same tools

Hi Tomás,

You're inheriting the chat service, so here is the reasoning behind one part of it. We call remote Model Context Protocol (MCP) servers through the MCP connector, a beta feature of the Claude Messages API that needs no MCP client on our side.

A remote server is free to change its tools whenever it likes. That is a risk for a long conversation, because the tools Claude receives could shift between turns. Our conversations also contain thinking blocks, and those face a prefix check: when an unpinned tool list changes, the next request can fail that check and come back as a 400 error.

The connector's answer is tool list pinning, also in beta. With `mcp-client-2026-09-15` or `mcp-client-2026-11-21` as the beta header, the API records what each server returns and puts it in an `mcp_tool_listing` block at the start of the response. Two habits make the API use that record on later turns instead of asking the server again:

1. Return the assistant message exactly as it arrived, listing block included.
2. Send the same MCP beta header on each request of the conversation.

Please treat the header as a single value. Every name that begins with `mcp-client` selects its own version of the connector, so a request should carry one of them, and it has to be one that the platform we call accepts. If someone adds `mcp-client-2026-11-21` while an older `mcp-client` name is still being sent, the request returns a 400 error. Replace the name rather than appending to it, and make the switch for new conversations so that running ones keep their header.

Good luck,
Ines